A presentation specialist who polishes documents for a research desk notices that the market value and share price at the top of a company summary have no box or gridlines around them. Her instinct is to add some, and she asks whether their absence is a mistake.

It is deliberate. In the tear-sheet skill of the S&P Global plugin, which lives in Anthropic's anthropics/financial-services repository on GitHub, bordered tables are reserved for financial data only. The key-value block under the company banner must not use a bordered table.

Header metrics such as market cap, EV (enterprise value) and stock price are therefore displayed as inline key-value pairs: a bold label followed by a regular-weight value on the same line, for example "**Market Cap** $124.7B". They sit in the right column of a borderless two-column layout, with no separate bordered table of their own.